**We have an RFC 6749 error handler from another provider. Will it understand everything Claude Platform OAuth sends to our redirect URI?**

Almost. The errors that `auth.claude.com` puts on your redirect URI are standard OAuth 2.0 (RFC 6749) errors with a single exception, `user_profile_already_linked`. Add a branch for that value, which reports that the customer's organization or the user profile is already linked to your app in another way.

Check what your handler does with the standard values too. `access_denied` means the person declined or can't approve this request, so it isn't always a deliberate refusal. `server_error` means `auth.claude.com` failed to process the request, and the right response is to ask the person to try again. Claude Platform OAuth is in beta, so this behavior can change.